**Q: How do I find out what Claude can reach from my Slack channel? And do I have to wait for an admin to hook up tools before it's any use?**

Ask Claude Tag directly in the channel:

```text
@Claude what can you access from this channel?
```

The reply shows what Claude can reach from there. A channel runs with the connections an admin set for it, so if your work needs one that is missing, such as the issue tracker or GitHub, an admin can add it.

You don't need to wait to get started. Asking scratch questions, getting digests of channels you don't follow, scheduling a weekly status digest and handing a thread to a teammate all work without any connection.